# Questions about the overlap period when leaving Claude Enterprise

During a migration to Claude Desktop on 3P (Claude Desktop using a third-party cloud provider or gateway for inference), the old and new environments run together for a time. Admins often raise these points about that stretch.

**We use the Enterprise Admin Console. Does that keep devices on our settings?**
Not alone. To enforce the settings, also deploy `forceLoginOrgUUID` in a machine-level managed profile.

**Should `forceLoginOrgUUID` name only the new organization?**
Not during the overlap. The key limits which organizations users can sign in to in Claude Desktop. List your Enterprise Admin Console organization plus each other organization people still need until the overlap ends.

**What has to be ready before users can import history?**
Member data export and the import wizard must be turned on, and devices must be able to reach the hosts used by sign-in import. The import prompt, the organization allowlist, and rollout by group are optional settings to choose at the same stage.

**Can we change our claude.ai SSO connection or SCIM directory now?**
Postpone those changes until the last import is done, or schedule the switch between waves.

**Who belongs in the pilot?**
A mix of roles. Where they apply, include a Claude Code CLI developer, a user of each restricted model, and a user from each identity group.

**What should the pilot exercise?**

- The history import, and the Primary Owner's history
- Each connector
- Web search on every network users work from
- What users see when a request is flagged
- Resuming a CLI session
- Cost reporting by user, and how spend shows up in the provider's billing console

Fix what turns up and update your user guide before moving each wave.